Plugin-dev's skill-development skill says not to use second person anywhere in a Claude Code plugin skill. It shows how to rewrite such lines as direct imperative instructions. This is marked bad:

```markdown
You should start by reading the configuration file.
```

This is marked good:

```markdown
Start by reading the configuration file.
```